**Q: My understanding is that our domain experts have to hand over hundreds of test cases in the first week of an agent project. Is that so?**

The first-week ask is much smaller. Anthropic's article "Don't let infrastructure slow down your agent build" lists a request called test case schema and data intake, which consists of an agreed schema for test inputs and expected answers, plus 5 test cases written by experts. Several groups usually share ownership: the business sponsor, the experts, data governance and system owners. According to the article, the request can be held up by expert availability and by data access sign-off.